**Our team tracks work in Jira. I believe the legal plugin from Anthropic's knowledge-work-plugins repository already includes a server for that?**

It does. For the project tracker category, the Legal Productivity Plugin includes an Atlassian MCP server, listed as Atlassian (Jira/Confluence). The plugin's files refer to this category with the placeholder `~~project tracker`, which stands for whichever tracker the user connects. Two other products are listed as options for the category: Linear and Asana. They are alternatives and not included servers, so Atlassian (Jira/Confluence) is the only project tracker server that the plugin includes.